Order matters when a C# program inserts a system instruction into a running Claude API conversation. The entry immediately before the instruction has to be a user message, and what comes after it is either nothing at all or an assistant turn. In the Claude C# SDK, the entry governed by this ordering within the `Messages` list is `SystemMessageParam`.

```csharp
List<MessageParam> messages = [new UserMessageParam { Content = "Review process() in utils.py." }];
messages.Add(new SystemMessageParam { Content = "From now on, include type annotations." }); // follows a user message, last entry
```